**Getting custom support for the Claude API or a large deployment**

A customer who wants custom support with the Claude API, or who has a large, complex deployment, can turn to the sales team at Anthropic for resources. The page for this is claude.com/contact-sales. Someone whose priority is beginning right away has a different option, since Anthropic also offers self-serve plans, and its Contact sales page recommends exploring them "to get started now."